`max_tokens` is set to 1024 in the request that Anthropic's Python async tool loop tutorial sends to the Claude Messages API. When a response stops for that reason, the loop ends, leaves the response out of `messages`, and prints `Claude stopped early: max_tokens`. The fix is to raise the value in this request and run the program again:

```python
response = client.messages.create(
    model="claude-opus-5-6",
    max_tokens=1024,
    tools=tools,
    messages=messages,
)
```